The `vault_credential.refresh_failed` event is one of the webhooks you can subscribe to in Claude Managed Agents (beta). It concerns the `mcp_oauth` credential type, which stores OAuth tokens for an MCP server in a vault, and it is emitted when such a credential cannot be refreshed. There are two triggers: the refresh token is invalid, or the OAuth server returned an irrecoverable error. The `mcp_oauth_validate` operation can then diagnose the reason.